**Finding out why a request to Claude failed**

An invalid API key or insufficient credits are examples of causes that stop a request to Anthropic's Messages API. In the Rust client from the Model Context Protocol (MCP) "Build an MCP client" tutorial, the way to identify the cause is to read the response body, which is printed right after the status. The error carrying both pieces begins with `Anthropic request failed with ...`.